A bakery's ordering helper contains a long hand-written `while` loop that reads each Claude reply, runs the requested note operation, appends the result and sends everything again. The Python developer maintaining it wants standing orders remembered on disk with far less code.

The Python SDK pairs two pieces for this. `BetaLocalFilesystemMemoryTool` implements the memory tool, Claude's store of files that last between conversations, on the local filesystem. The tool runner replaces the loop:

```python
import anthropic
from anthropic.tools import BetaLocalFilesystemMemoryTool

client = anthropic.Anthropic()
memory = BetaLocalFilesystemMemoryTool(base_path="./memory")

runner = client.beta.messages.tool_runner(
    model="claude-opus-5-6",
    max_tokens=1024,
    messages=[{"role": "user", "content": "Remember that Café Lune takes 30 croissants every Friday."}],
    tools=[memory],
)

final_message = runner.until_done()
print(final_message.content)
```

The object itself goes in `tools`, and `until_done()` returns the final message. The runner sits under `client.beta`, yet the memory tool requires no beta header.